Kenji wants his data-migration agent to run end to end in a scratch environment without pausing at each step. He worries that turning off the prompts will also switch off the block list he wrote.

In the Claude Agent SDK, `bypassPermissions` mode fits, and his rules survive it. The permission mode is the fourth step of evaluation. There, Claude Code approves each call that reaches the step, unless it's one of the actions no mode auto-approves. Deny rules and ask rules are evaluated earlier, so they still apply: a matching deny rule blocks the call, and an applicable ask rule sends it to the `canUseTool` approval callback.

TypeScript options:

```typescript
permissionMode: 'bypassPermissions',
disallowedTools: ["Bash(rm *)"]
```

That rule denies calls matching `rm *` as written. Other `Bash` calls, including `/bin/rm`, fall through to the mode.